**Q: For `find_one_by` on the Claude Tag Slack channel data source, I just pass the workspace object's `id`, right?**

No, it takes a different identifier. In the Anthropic Terraform provider's `anthropic_beta_claude_tag_slack_channel` data source, `find_one_by` requires `slack_workspace_id`, the Slack workspace whose channels to list. The value is Slack's identifier for the workspace, the same one that appears in the channel object's `slack.workspace_id`. It is not the workspace object's `id`.

Slack's workspace identifiers start with `T`:

```hcl
data "anthropic_beta_claude_tag_slack_channel" "example" {
  find_one_by = {
    slack_workspace_id = "T0123ABCD"
  }
}
```

`find_one_by` as a whole is optional, but `slack_workspace_id` is required within it. Its other attribute, `slack_channel_id`, is optional.